Bash command output files were handled differently starting with Claude Code 2.1.251. The release changed two steps, how the files are created and how they are read back, for commands that run in the sandbox. The outcome is that a sandboxed command cannot redirect those output files and cannot replace them.